Marisol runs a small bakery and wants Claude to produce her weekly order sheets the same way every time. She has written instructions, a price-calculating script, a long supplier guide and a logo, and she wonders where each piece belongs.

The skill-creator skill in Anthropic's claude-plugins-official repository answers this in its skill writing guide. It describes a skill as a directory with one required file, SKILL.md, made of YAML frontmatter (`name` and `description` are required) followed by Markdown instructions. Everything else is an optional bundled resource:

```
skill-name/
├── SKILL.md (required)
└── Bundled Resources (optional)
    ├── scripts/
    ├── references/
    └── assets/
```

Her script goes in `scripts/`, which holds executable code for deterministic or repetitive tasks. The supplier guide goes in `references/`, for docs loaded into context as needed. The logo goes in `assets/`, for files used in output such as templates, icons and fonts.